Playing a video file continuously into a Zoom meeting at 30 fps takes three measures in the Zoom plugin's Windows virtual camera example. The loop sleeps 33 ms after each frame to pace the output. It converts every frame from BGR to YUV420 using `cv::COLOR_BGR2YUV_I420`. It rewinds to frame 0 through `cv::CAP_PROP_POS_FRAMES` whenever a read fails. The file itself is opened with OpenCV's `cv::VideoCapture`.

```cpp
cap.set(cv::CAP_PROP_POS_FRAMES, 0);
cv::cvtColor(frame, yuv, cv::COLOR_BGR2YUV_I420);
std::this_thread::sleep_for(std::chrono::milliseconds(33));
```